**`http://localhost/…` as a redirect URI**

`http://localhost/…` is a redirect URI form that an authorization server for a Claude connector should accept, matching it with the port ignored, just as it does for loopback IP values like `http://127.0.0.1/…`. RFC 8252 section 8.3 discourages the use of `localhost`. Claude Code nonetheless declares it in its Client ID Metadata Document (CIMD), the document served at its `client_id` URL that lists its `redirect_uris`, so accepting it keeps the server compatible with Claude Code.